An operations manager at a property firm has agents that read incoming tenant emails and take actions in response. One day she asks what happens if an email contains hidden instructions meant to hijack an agent, or if an agent slowly wanders away from the task it was given.

Runlayer, an AI security and enablement platform powered by Claude, lists a feature called Runtime Security for these cases. Runlayer says the feature protects a business from rogue agent actions. The examples it names are prompt injection, credential and PII (personally identifiable information) exposure, data exfiltration and intent drift. Her two scenarios appear on that list: planted instructions in an email are a case of prompt injection, and an agent straying from its purpose is intent drift.